# How to set up a C# project for an MCP client

The Model Context Protocol (MCP) is an open standard through which a client program connects to servers that offer tools. These steps prepare a .NET console application that becomes an LLM-powered chatbot: it talks to Claude and connects to MCP servers.

**1. Check the prerequisites.** You need .NET 10.0 or higher, a computer running Windows, Linux or macOS, and an Anthropic API key, which you get from the Claude Console.

**2. Create the project and add four packages.**

```bash
dotnet new console -n QuickstartClient
cd QuickstartClient
dotnet add package ModelContextProtocol
dotnet add package Anthropic
dotnet add package Microsoft.Extensions.Hosting
dotnet add package Microsoft.Extensions.AI
```

**3. Store the key in .NET user secrets.** Initialize user secrets first, and then save the key under the name `ANTHROPIC_API_KEY`.

```bash
dotnet user-secrets init
dotnet user-secrets set "ANTHROPIC_API_KEY" "<your key here>"
```

**4. Load the configuration in `Program.cs`.** The file opens with five `using` directives and a host builder whose configuration draws on environment variables and user secrets.

```csharp
using Anthropic;
using Microsoft.Extensions.AI;
using Microsoft.Extensions.Configuration;
using Microsoft.Extensions.Hosting;
using ModelContextProtocol.Client;

var builder = Host.CreateApplicationBuilder(args);

builder.Configuration
    .AddEnvironmentVariables()
    .AddUserSecrets<Program>();
```

At this point the project is the beginning of a console application that can read the API key from user secrets. Later code fetches the value with `builder.Configuration["ANTHROPIC_API_KEY"]`, using the same name that step 3 gave the secret.